**The `--claudeai` flag**

`--claudeai` is a flag of `claude plugin marketplace add` that adds a marketplace listed by claude.ai, using its name. Find the name by running `claude plugin marketplace list` in your shell and reading the `From claude.ai:` section. It needs Claude Code v2.1.273 or later, with plugins syncing from your claude.ai account.

```bash
claude plugin marketplace add --claudeai claudeai-organization-library
```

Inside a session there is an equivalent: run `/plugin`, open the **Marketplaces** tab, and select the claude.ai marketplace there.